**Worked Example: A LinkedIn Message to a Champion Who Changed Jobs**

A rep learns that one of their champions has moved to a new employer and wants to send a first LinkedIn message. The formats guide in the Common Room plugin's compose-outreach skill, found in Anthropic's knowledge-work-plugins repository, supplies both the constraints and the tone.

**Constraints.** The message may be 300 characters at most. The guide puts the platform limit at 400 and says it targets 300 to prevent overruns. A first message carries no attachments and no links. It also contains no pitch, since its purpose is only to open a door.

**Structure.** Three pieces appear in order: a personal acknowledgment of what the sender noticed about the recipient, one brief sentence on why the sender reached out, and a soft invitation to connect or respond. The guide's general example reads:

> Saw your post about [topic] in [community] — our team has been thinking about the same problem. Would love to share what we've learned. Open to a quick chat?

**Tone.** For a champion job change, the guide asks for a warm, congratulatory voice. The sender celebrates the person first and only then gently explores the new opportunity.

**Applying it.** An illustrative draft that follows these rules:

> Saw your move to [new company]. Congratulations, that's well deserved! Wanted to say hello and hear what you're taking on there. Open to catching up once you're settled?

The congratulation serves as the personal acknowledgment and comes first. The next sentence gives the reason for writing without naming a product, and the closing question is the soft invitation. Nothing is linked or attached, and the draft sits well under 300 characters.